# Questions and answers: claude.ai marketplaces in Claude Code

A marketplace is a catalog of Claude Code plugins. These answers apply to terminal sessions where plugins sync from your claude.ai account, on Claude Code v2.1.273 or later.

**Where do I add a marketplace that claude.ai lists for me?**
There are two places. In a session, run `/plugin`, go to the **Marketplaces** tab and select it. In your shell, find its name with the list command and pass that name to the add command with `--claudeai`:

```bash
claude plugin marketplace list
claude plugin marketplace add --claudeai claudeai-organization-library
```

The list output groups these marketplaces under `From claude.ai:`.

**Why does the name in Claude Code differ from the one on claude.ai?**
Claude Code registers the marketplace under a local name that begins with `claudeai-` and is derived from the claude.ai listing. "Organization library" turns into `claudeai-organization-library`, and that is what follows the `@` when you install:

```bash
claude plugin install <plugin>@claudeai-organization-library
```

**Does every entry under `From claude.ai:` take the `--claudeai` flag?**
No. Git-based marketplaces shared through claude.ai can appear there too, each with a printed source. Add those by that source with the ordinary `/plugin marketplace add` or `claude plugin marketplace add` command.

**The marketplace suddenly shows no plugins. Was it removed?**
Check your sign-in. After you sign out, or sign in to a different claude.ai organization, the marketplace remains configured but lists nothing.

**Do my installed plugins stop working in that case?**
They don't. Plugins you already installed from the marketplace keep loading.